**We use the Claude API with Claude Desktop on 3P and rely on discovery. The default is whichever model gets discovered first, right?**

Not on current versions. In Claude Desktop on third-party (3P), when `inferenceModels` (the picker's model list) is unset, model discovery fills the picker, and you haven't set a default model, the Claude API uses Claude Code's default model, and the picker lists that model first. The same holds for Claude Platform on AWS and Claude Models on Google Cloud (Anthropic managed). Anthropic's model catalog names that model, and where the app doesn't fetch the catalog, the copy that ships with the app names it.

Before Claude Desktop 19.28495.1, a device that the Enterprise Admin Console managed did use the first discovered model. Other providers use the first discovered model as the default.